A developer who wants Claude to work with a database, an API, or another service needs a way to link the model to that system, since Claude can't access external systems by default. The link is made by letting Claude ask for data and having the developer's server retrieve it. This benefit, known as external system integration, comes from Claude's tool use feature.